When a direct attack on a competition math problem stalls, a solver needs a list of other moves to try. Anthropic's math-olympiad plugin gives its solver subagents such a list, drawing on Pólya's problem-solving moves and on olympiad practice. That list is the reference file titled "Solver Heuristics (Pólya + Olympiad Practice)", saved as `solver_heuristics.md` among the plugin's skill references in the claude-plugins-official repository on GitHub.